Support agents at a bicycle manufacturer get help from Claude in several places. A warranty bot runs on the Claude Messages API, managers draft replies in claude.ai Enterprise seats, one analyst uses Claude in Chrome, and a contractor has a personal Pro plan. The integration developer is asked whether one log of Anthropic staff views spans all four.

It doesn't. Access Transparency, which writes `anthropic_access` activities to an eligible organization's Compliance API Activity Feed, does not cover Claude for Enterprise and Claude Apps: claude.ai Enterprise seats, Claude for Work, Cowork and Claude in Chrome. The consumer plans, Claude Free, Pro, Max and Ultra, are excluded as well.

Only the warranty bot can qualify, since coverage applies to prompts and responses sent through the Messages API or Claude Code sessions, on features that zero data retention covers and on platforms listed as covered.